**Team memo: ground rules for `org:admin` sign-ins with `ant`**

To everyone who administers our Claude Console organization with the `ant` CLI:

1. **Who and with what.** Signing in with the `org:admin` scope takes the admin role, and organization commands for the Admin API, such as `ant organization:users list`, take the latest `ant`. An admin sign-in can make changes across the organization, unlike a usual sign-in, which works in one workspace.

2. **Where.** `ant auth login` is an interactive sign-in, intended for local development and scripting on your own machine. CI, servers and containers use Workload Identity Federation. The CLI's other credential options are API keys and named profiles.

3. **Which flag.** Start with `ant auth login --profile admin --admin`. The `--admin` flag adds `org:admin` on top of the scopes that a sign-in already requests. If you get `This organization doesn't allow signing in without an API key`, substitute the flag:

   ```bash
   ant auth login --profile admin --scope "org:admin"
   ```

   A token obtained this way manages the organization but can't call Claude.

4. **The exception.** Organization webhooks need another way of signing in, so the admin sign-in above doesn't apply to them.

5. **Finishing.** The sign-in leaves `admin` as the active profile, the one that commands use when they name none. If you have another profile, return to whichever was active before, for example with `ant profile activate default`. The admin credential remains on disk after that, and `ant auth logout --profile admin` removes it. If `admin` is your only profile, run `ant auth logout --all` so that it doesn't stay active.